**Is thinking titles' HIPAA status the same as its ZDR status? And what happens if a HIPAA-enabled org tries the feature?**

The two differ. Thinking titles, the beta Messages API feature that streams short status lines while Claude thinks (`/v1/messages` with `display: "titles"`), are eligible for zero data retention, with restrictions for Covered Models, but are not eligible for HIPAA.

For a HIPAA-enabled organization, the beta header itself triggers the failure: any request carrying `thinking-display-titles-2026-12-01` comes back with a 400 error. Such an organization should leave the header off and give `thinking.display` a value other than `"titles"`.